# Names that disappeared in version 1 of the Anthropic Python SDK

The upgrade from `0.x` to version 1 of the Anthropic Python SDK (`pip install --upgrade "anthropic>=1,<2"`) removed several deprecated type aliases, exports and constants. They fall into three groups, depending on what takes their place.

**Straight renames.** Two names have a direct successor inside the SDK. The beta type alias `anthropic.types.beta.BetaBase64PDFBlockParam` is replaced by `anthropic.types.beta.BetaRequestDocumentBlockParam`. In the agent toolset module, the constant `anthropic.lib.tools.agent_toolset.READ_MAX_BYTES` is replaced by `anthropic.lib.tools.agent_toolset.DEFAULT_MAX_FILE_BYTES`.

**Types that now come from `httpx2`.** Version 1 is built on `httpx2`, an API-compatible fork of the `httpx` HTTP library. The top-level exports `anthropic.Transport` and `anthropic.ProxiesTypes` were aliases of `httpx` types and are gone, along with the private `anthropic._types.AsyncTransport` and `anthropic._types.ProxiesDict`. Code that referred to them imports `httpx2.BaseTransport`, `httpx2.AsyncBaseTransport` and `httpx2.Proxy` directly.

**Constants with no successor.** `anthropic.HUMAN_PROMPT` and `anthropic.AI_PROMPT` belonged to the legacy Text Completions API, reached through `client.completions.create()`. That API was removed from the SDK and the two constants went with it. No new constant stands in for them, so the calling code moves to the Messages API and `client.messages.create()`.

```python
# 0.x
from anthropic import Transport, ProxiesTypes
from anthropic.types.beta import BetaBase64PDFBlockParam
from anthropic.lib.tools.agent_toolset import READ_MAX_BYTES

# version 1
from httpx2 import BaseTransport, Proxy
from anthropic.types.beta import BetaRequestDocumentBlockParam
from anthropic.lib.tools.agent_toolset import DEFAULT_MAX_FILE_BYTES
```

The first two groups are edits to imports and annotations. The third requires rewriting the request itself.